`Message` is the union type in the Python Agent SDK that covers every possible message. It has seven members: `UserMessage`, `AssistantMessage`, `SystemMessage`, `ResultMessage`, `StreamEvent`, `RateLimitEvent` and `ConversationResetMessage`. The `query()` function returns an `AsyncIterator[Message]`, so each item it yields belongs to one of these seven types.

```python
Message = (
    UserMessage
    | AssistantMessage
    | SystemMessage
    | ResultMessage
    | StreamEvent
    | RateLimitEvent
    | ConversationResetMessage
)
```